**`setup.force` in a token rotation upgrade**

`setup.force`, set to `true` on the command line, makes the setup component of Anthropic's MCP tunnel Helm chart run during an upgrade, which it otherwise skips. The setup component is the part that authenticates through Workload Identity Federation and fetches the tunnel token. For a Claude Platform MCP tunnel (research preview) with programmatic access, rotation means first incrementing `tunnel.tokenVersion` in `values.yaml`, then running:

```bash
helm upgrade mcp-tunnel \
  oci://us-docker.pkg.dev/anthropic-public-registry/charts/mcp-tunnel \
  --version 2.1.0 \
  -n mcp-tunnel \
  -f values.yaml \
  --set setup.force=true
```